**`anthropic.plan` and `anthropic.seat_type`**

`anthropic.plan` is a Claude Code OpenTelemetry attribute that reports the plan as `pro`, `max`, `team` or `enterprise`. It appears only when the session uses a claude.ai sign-in. `anthropic.seat_type` reports the seat type as `premium`, `standard`, `usage_based` or `other`, and appears only when the session uses a claude.ai Team or Enterprise sign-in. Claude Code includes both when they are available, and both require v2.1.317 or later.